The timestamp on Claude's reply in an exported claude.ai chat marks the end of generation, not the start. The timestamp on the user's turn marks when that person sent it. Both values come from the same field, `created_at`, in the Get chat messages response of the Claude Compliance API (available only to Claude Enterprise), so read `role` to know which meaning holds.

```json
[
  {"role": "user", "created_at": "2026-04-10T08:09:10Z"},
  {"role": "assistant", "created_at": "2026-04-10T08:09:11Z"}
]
```

In this abbreviated pair, the first time is a send and the second is a completion.